Hannah benchmarks two versions of a sales-ledger agent. In one, Claude requests each page of records itself. In the other, a script Claude writes does the paging. She asks whether both should avoid reprocessing earlier input in the same way.

Prompt caching, which stops the Claude API from reprocessing the same prefix, matters differently in each. The Claude Cookbook's paginated-tool demo (November 2, 2026) sent `cache_control` with every direct-call request, where each page lands in the conversation. Its programmatic tool calling version, where the script runs in a code execution container, left caching out. The pages go to the script, so the prompt doesn't grow and there is nothing to cache. In Python, with `extra` as the keyword arguments added to each request:

```python
extra = {"cache_control": {"type": "ephemeral"}}  # direct calls
if scripted:
    extra = {}
```